# Worked example: from one Spring Launch brief to a team skill in Claude Cowork

Priya runs marketing campaigns and has rough notes for a spring launch. She creates a folder, `Campaigns / Spring-Launch`, and drags in three files: `strategy-notes.docx`, `brief-template.docx` and `brand-guidelines-2026.pdf`. In the Claude desktop app she gives Claude access to it. Claude Cowork will read from this working folder and write its output back there.

Her prompt names what the brief must contain: objective, audience, key message, channel plan, timeline and success metrics. Stating those sections up front is what makes the result follow her team's template and not a generic outline. In the same message she asks for a short kickoff deck built from the brief, because producing both in one pass keeps the slides and the brief on the same story. Both files are written next to her notes, so the campaign folder is complete from day one.

Priya then spends a few minutes telling Claude her own rules for this task, including the brand voice and the metrics framework her team uses. To keep that work, she sends:

```
Make what we've done in this task so far into a skill called /campaign-brief.
```

She reviews the skill and checks whether Claude has already saved it, ready to save it herself if not. The `/campaign-brief` skill now carries her template, brand voice and metrics framework. She shares it with her teammates, so every campaign owner begins from the same structure and stakeholders see one brief format regardless of who runs the program.